Debugging a Claude Sonnet 5.5 reply that mixes reasoning, prose and tool requests means telling those parts apart, since each exposes different attributes in the Anthropic Python SDK. Reasoning is read from `block.thinking` (with `block.signature`), prose from `block.text`, and a tool request from `block.name`, `block.input` and `block.id`. The field that separates them is `block.type`, whose value is `thinking`, `text` or `tool_use` for these entries of `response.content`. The Claude API response also reports its ID, stop reason and model at the top level:

```python
print(f"Response ID: {response.id}")
print(f"Stop reason: {response.stop_reason}")
print(f"Model: {response.model}")
for i, block in enumerate(response.content):
    print(f"Block {i + 1}: Type = {block.type}")
```